Five rows fill the spreadsheet that a marina's operator just sent over: two agents and three helpers that they delegate to, each with an ID and a list of permissions for the berth-booking tools. The administrator wonders whether the helpers can go without accounts.

They can't. The marina uses self-hosted Claude Managed Agents with Keycloak as the authorization server for the workload authorization grants that the deployment signs. Keycloak doesn't check `agent_id`, so every existing agent and subagent gets a user of its own, five in this case. Working from the IDs and scopes that the operator supplied, the administrator adds each user with no group. On the **Role mapping** tab, she assigns only the roles that belong to that agent's scopes. Keycloak adds a `default-roles-` role by itself, and that one can stay. Each user is then linked to its agent on the **Identity provider links** tab.